Approval for Anthropic's Cyber Verification Program came through last week, the AWS account is linked, and still a phishing-simulation platform's developers see no difference in their access to Claude.

The likely missing step is a per-account switch. The Cyber Verification Program, which gives approved organizations more access, has access levels that you turn on for each linked AWS account or Google Cloud project. A linked account is one that the organization has proved it administers. Once approved, the team opens the program's page in the Verification Portal and turns the levels on under **Access on linked accounts**. The portal can ask for billing details first, and a change can take some time to reach the account. The Claude Help Center explains what each platform needs. Teams using Enterprise Frontier Safeguards (EFS) should read the guidance on combining the two first, because some platforms need different steps.